**We have a little ticket-routing bot on Claude Haiku 4.5 in Microsoft Foundry hosted on Azure, and I'd love for it to think about each lookup before acting. Possible?**

It is, as a beta. What you're describing is interleaved thinking: reasoning placed between tool calls. On Microsoft Foundry (hosted on Azure), Claude Haiku 4.5 is the single model with beta status for it in the Messages API. Two conditions both apply. The request has to use extended thinking, which is deprecated, and it has to carry the beta header `interleaved-thinking-2025-05-14`. If you want to avoid the beta, Claude Haiku 5.5 has interleaved thinking listed as available on that same platform.